**Will my 404s show up as Compliance API access?**

*Newcomer here, sorry if this is obvious. I requested Security posture results for a linked organization whose Security posture page had been turned off, using our parent organization's key, and got a 404. No data came back, so nothing was recorded, correct?*

An activity was recorded if the request cleared the earlier gates. The Security posture endpoint writes one `compliance_api_accessed` activity for a failed request just as it does for a successful one. The request must use a key for the parent organization or a key for a single organization on Claude Enterprise, pass the key, scope, and version checks, and carry no query parameter. If yours did, the 404 left one activity whose `url` names the organization you asked for.